`settings.model` is an optional string on `anthropic_beta_claude_tag_slack_channel`, the Anthropic Terraform provider resource describing a Slack channel set up for Claude Tag. It gives the model Claude uses. The value may be the identifier of a model or the name of a model line, and in both cases it must be one that the organization is entitled to for Claude Tag. Null clears the setting, after which it is inherited.